**Matching a session task to the right SDK path**

Work on a Claude Managed Agents (beta) session falls into four groups in the Python and TypeScript SDKs. To send, list or stream events, code goes through `sessions.events`. To list, retrieve or archive threads, it goes through `sessions.threads`. To add, retrieve, update, list or delete the resources of a session, it uses `sessions.resources`. Creating, retrieving, updating, listing, deleting or archiving the session itself happens on the parent of those three, `client.beta.sessions`.